Next week a street festival will run past a pub, and the manager expects her usual staffing pattern to fall short. She has to add a few shifts and rethink the rest of the week around the event.

If the pub schedules with Planday, the early-access Planday integration for Claude offers two ways to work. One is shift by shift: a user can draft, assign and publish shifts individually through conversation. The other suits the festival week, because a user can ask Claude to factor in upcoming events to help coordinate the next week's schedule. The manager might draft an extra Friday evening shift, assign it to a bartender and publish it, or she might describe the festival and ask Claude to take it into account while helping her coordinate the week.